Before installing a stranger's packages on his laptop, a freelance web designer would like some fence around the install step. He has never used such a tool and wants the smallest possible first try.

The `srt` command from Anthropic's Sandbox Runtime wraps any command with security boundaries, so he writes `srt` in front of what he would normally type. A harmless `echo` makes a good first run. Adding `--debug` turns on debug logging, and `--settings` points srt at a custom settings file, the JSON file that lists the network and filesystem restrictions.

```bash
# Run a command in the sandbox
srt echo "hello world"

# With debug logging
srt --debug curl https://example.com

# Specify custom settings file
srt --settings /path/to/srt-settings.json npm install
```

The last line is his case: `npm install` runs under the rules in the file he names, and that file must exist.